Zoom Rivet, Zoom's official API client library, is set up in TypeScript by importing the default export of `@zoom/rivet` and constructing a client with three options. The example in the OpenAPI reference of the Zoom plugin for Claude (anthropics/knowledge-work-plugins) fills `accountId`, `clientId` and `clientSecret` from the environment variables `ZOOM_ACCOUNT_ID`, `ZOOM_CLIENT_ID` and `ZOOM_CLIENT_SECRET`.

```typescript
import Zoom from '@zoom/rivet';

const zoom = new Zoom({
  accountId: process.env.ZOOM_ACCOUNT_ID,
  clientId: process.env.ZOOM_CLIENT_ID,
  clientSecret: process.env.ZOOM_CLIENT_SECRET,
});
```